One AWS CLI call tests the credentials that will sign Claude Platform on AWS requests with SigV4:

```bash
aws sts get-caller-identity
```

Those credentials must be set up in a way the SDK supports, and AWS recognizes several origins. EC2 offers the instance metadata service (IMDS), and ECS has container credentials. IRSA and GitHub Actions use web identity through `AWS_ROLE_ARN` and `AWS_WEB_IDENTITY_TOKEN_FILE`. Files work too: `~/.aws/credentials`, or `~/.aws/config` with SSO and `credential_process`. So do the variables `AWS_ACCESS_KEY_ID`, `AWS_SECRET_ACCESS_KEY` and `AWS_SESSION_TOKEN`. All of these belong to the AWS default credential provider chain.